The JWT (JSON Web Token) payload in the Zoom plugin's Cobrowse SDK example has six fields: `user_id`, `app_key`, `role_type`, `user_name`, `iat` and `exp`. The `app_key` field is set to the SDK Key, while the user's ID, role and name come from the arguments of the token function.

```javascript
const payload = {
  user_id: userId,
  app_key: SDK_KEY,
  role_type: roleType,  // 1 = customer, 2 = agent
  user_name: userName,
  iat: iat,
  exp: exp
};
```